**How to build and fine-tune a query model with scArches**

These steps follow `scarches_mapping.md`, part of the scvi-tools skill in the bio-research plugin of Anthropic's knowledge-work-plugins repository. scArches places a new dataset (the query) onto a pre-trained reference model.

**1. Load the reference and the query.** The saved model must have been trained with scvi-tools. For label transfer, use `scvi.model.SCANVI.load(...)` instead of the SCVI loader.

```python
import scvi
import scanpy as sc

reference_model = scvi.model.SCVI.load("reference_model/")
adata_query = sc.read_h5ad("query_data.h5ad")
```

**2. Match the genes.** The guide marks this step as critical. Check how many genes the two datasets share, then subset the query to the reference genes.

```python
reference_genes = reference_model.adata.var_names
query_genes = adata_query.var_names
common_genes = reference_genes.intersection(query_genes)
adata_query = adata_query[:, reference_genes].copy()
```

A note in the guide says that `prepare_query_anndata` fills missing genes with zeros automatically.

**3. Store raw counts and align the query.** The second call makes the query's data structure match the reference.

```python
adata_query.layers["counts"] = adata_query.X.copy()
scvi.model.SCVI.prepare_query_anndata(adata_query, reference_model)
```

**4. Create the query model.** It starts from the reference weights. As the guide describes it, the architecture and encoder weights are inherited, the encoder weights stay frozen by default, and the decoder is the part fine-tuned for the query.

```python
query_model = scvi.model.SCVI.load_query_data(adata_query, reference_model)
```

**5. Fine-tune and inspect training.** Weight decay is set to zero for less regularization during fine-tuning. Plotting the `elbo_train` history is the guide's check on training.

```python
query_model.train(
    max_epochs=200,
    plan_kwargs={"weight_decay": 0.0}
)
query_model.history['elbo_train'].plot()
```